**The `toolrunner` package and its tool constructor (Go)**

`github.com/anthropics/anthropic-sdk-go/v2/toolrunner` is the Claude Go SDK package that provides `NewBetaToolFromJSONSchema`. That function accepts a name, a description and a handler, in that order, and builds a tool for the tool runner (beta), the helper that runs tools when Claude calls them. Two values come back, the tool and an error, and the error should be checked.

```go
type EchoInput struct {
	Text string `json:"text" jsonschema:"required,description=Text to repeat"`
}

echo, err := toolrunner.NewBetaToolFromJSONSchema(
	"echo",
	"Repeat the given text.",
	func(ctx context.Context, input EchoInput) (anthropic.BetaToolResultBlockParamContentUnion, error) {
		return anthropic.BetaToolResultBlockParamContentUnion{
			OfText: &anthropic.BetaTextBlockParam{Text: input.Text},
		}, nil
	},
)
if err != nil {
	log.Fatal(err)
}
```